**My health check flags an Anthropic webhook endpoint whenever `disabled_reason` isn't null, and now everything is flagged. What did I get wrong?**

A working organization webhook endpoint has an empty string in `disabled_reason`, not a null:

```json
{
  "state": "enabled",
  "disabled_reason": ""
}
```

Base the check on `state` instead. For these endpoints (beta, Claude API) it takes one of two values, `enabled` or `disabled`. `disabled_reason` holds text only when Anthropic disabled the endpoint, and it explains why. Anthropic does that when the endpoint returns a `3xx` redirect, when its URL resolves to a non-public IP address, or when deliveries keep failing.

Keep the health check running. Anthropic doesn't notify you when it disables an endpoint, and events skipped while it is disabled aren't sent later.